Two analysts at a shipping firm wonder how their numbers would reach Claude. One works inside the company's main business system and data warehouse all day. The other has only a few exported files on his laptop. The Finance plugin for Claude accepts data in both situations. The first analyst can connect the ERP, the data warehouse and spreadsheet tools via MCP, which gives the plugin direct data access. The second can skip the connection: he pastes data or uploads files for analysis. A live connection is therefore optional, and either route feeds work such as account reconciliation or variance analysis. Whichever they choose, all outputs should be reviewed by qualified financial professionals before use in reporting or filings.